Version 5.13.5+ is needed before a Zoom Meeting SDK app can request local recording permission. A participant who is not the host needs 5.12.8+ for raw streaming, the host can stream raw data from 5.11.0+, and raw recording is available from 5.9.0+. These four minimums for accessing raw meeting data come from the Windows raw video capture guide bundled in the Zoom plugin for Claude.